Thinking on Claude Sonnet 4.6 is listed as "Adaptive (extended deprecated)". The first half means that the model supports adaptive thinking: Claude Sonnet 4.6 decides for itself how much to think, and the effort parameter steers that decision. The second half refers to extended thinking, the manual mode from earlier models that uses `budget_tokens`, which is deprecated on Claude Sonnet 4.6.